**Q: The doubled `result.result` in Claude batch code confuses me. What is on each item when I loop over Message Batch results in Python?**

The outer `result` is just the loop variable for one item from `client.messages.batches.results(batch.id)`. Two values on it matter first. `result.custom_id` tells you which of your requests the item belongs to. `result.result.type` reports how that request turned out: `"succeeded"`, `"errored"`, `"canceled"` or `"expired"`.

Anthropic's end-to-end example for the Message Batches API checks the type before touching Claude's message:

```python
for result in client.messages.batches.results(batch.id):
    if result.result.type == "succeeded":
        msg = result.result.message
        print(result.custom_id, msg.content)
```

`result.result.message` is read for successes only. Items with any other outcome are passed over, so with this pattern they never reach your collected output.